`source` is a field on each limit in the workspace responses of Claude's Rate Limits API, part of the Admin API, and it records where the value comes from. `{"type": "workspace"}` marks an override stored for the workspace. `{"type": "organization"}` marks a value inherited from the organization, and in that case `value` equals `org_limit`, the organization-level figure. Inherited items appear in a list request made with `include_inherited=true`, for example:

```json
{
  "type": "output_tokens_per_minute",
  "value": 800000,
  "org_limit": 800000,
  "source": { "type": "organization" }
}
```